**The `slack_workspace` level under `sources`**

`slack_workspace` is among the settings levels that `sources` can name in the `anthropic_beta_claude_tag_slack_channel` data source of the Anthropic Terraform provider (public beta). The data source reads a Slack channel set up for Claude Tag, and `sources` records where each setting's value comes from. The level contains one read-only string, `slack_workspace_id`, the workspace's identifier, which starts with `slws_`. The schema defines it for `environment_id`, `guest_policy` and `instructions`:

```
sources.environment_id.slack_workspace.slack_workspace_id
sources.guest_policy.slack_workspace.slack_workspace_id
sources.instructions.slack_workspace.slack_workspace_id
```